**Q: I keep typing out the same commit routine for Claude Code, step by step, every single time. Can I save it and run it when I choose?**

Put the routine in a skill as task content. Task content is the type of skill content that gives Claude step-by-step instructions for one specific action, and commits, deployments and code generation are typical cases. Write the steps as Markdown in the skill's `SKILL.md` file, below the YAML frontmatter.

Actions like these are often ones you want to start yourself by typing `/skill-name`, instead of leaving the timing to Claude. Claude can use skills on its own when they seem relevant, so add `disable-model-invocation: true` to the frontmatter if you want to prevent automatic triggering.